**Does a Claude beta need a different name in Microsoft Foundry or Google Cloud?**

No renaming is needed, because an experimental Claude feature keeps one beta name wherever it is accepted. The thing to confirm is whether the platform accepts that particular beta, since not all platforms accept all of them. Delivery also matches the Claude API on Claude in Microsoft Foundry, on both Claude Models on Google Cloud offerings (Anthropic managed and Google managed), and on Claude Platform on AWS. Each of these receives the name in the `anthropic-beta` header.